**Q: We're on Claude Enterprise and I'd love to try the vulnerability scanner on one of our repos. How do I get it going, and what will the results look like?**

An Enterprise admin first has to enable Claude Security, Anthropic's codebase vulnerability scanner, in the admin console. After that, as Anthropic described it on August 21, 2026, users go to claude.ai/security and select a repository to scan with Claude Mythos 5. Claude scans the codebase for vulnerabilities and returns each finding with a CWE (Common Weakness Enumeration) category, a confidence rating, a severity rating and a suggested fix. At that date, Claude Security was in public beta for Claude Enterprise customers.